During a cleanup, someone at a fitness coaching startup archives a service account that looked unused. Billing to customers halts, new sign-ups can't finish connecting, and the OAuth app's page in the Claude Console offers a **Delete app** button.

The archived account was the operator service account, the non-human account that bills customers under Linked billing. That Claude API beta lets customers pay for a product's Claude usage through their own Claude organization. Until the app has a new operator service account, nothing can bill as the app, and `auth.claude.com` refuses every code exchange, the last linking step in which the back end trades a one-time code for a connection.

The Console says that the service account no longer exists, but the app doesn't need to be deleted. The remedy is to unlink customers in the Console, select a new operator service account, and have customers link again.